**Q: My MCP server returns links to files. What's the cleanest way to list them in an app built on the TypeScript Agent SDK?**

Read `resourceLinks`. When an MCP tool's result includes `resource_link` blocks, the `tool_use_result` on the `SDKUserMessage` is an object with a `resourceLinks` array of `SDKMcpResourceLink` entries, from Agent SDK v0.3.257 onward. Claude sees every link as a text line in the `tool_result` block, but you should render from the array instead of parsing those lines.

Plan for gaps. The array is absent when a result has no links, and it's also absent on results from subagents. Claude Code keeps no more than 50 links per result, and it adds no further links after the array hits 64 KiB of serialized JSON.